**Q: A teammate wrapped our `with-network-secrets` line in an `if`. Isn't that command always present in Claude Code cloud sessions?**

It isn't. `with-network-secrets` is the prefix that lets a setup script command use the cloud environment's network secrets, and some Claude Code cloud sessions start without it. A setup script should therefore test for it before calling it:

```bash
#!/bin/bash
if command -v with-network-secrets; then
  with-network-secrets npm install -g @example/cli --registry https://npm.example.com
fi
```

This install uses the secret saved for `npm.example.com`. When the check fails and the install is skipped, ask Claude to try the install command inside the session, leaving off `with-network-secrets`. Keep in mind that a prefixed command and the programs it launches can use any of the environment's network secrets and the session's GitHub access.